**Advisor tool and thinking blocks**

With the advisor tool (Claude API, beta), thinking is not a dependable channel between the executor, which does the task, and the advisor, which gives strategic guidance. In one direction, you shouldn't count on the advisor seeing the executor's thinking blocks, so a plan that exists only there might never reach it. In the other direction, the executor gets the advice text alone and not the advisor's thinking.